**The Connectors card**

The **Connectors** card is where administrators of Claude for Government view and create connectors, the links between Claude and external services that run Model Context Protocol (MCP) servers. It sits under **Integrations** on the page reached through **Settings > Config**. Tenant administrators and organization owners open the card to see connectors, and they click **Add connector** to create one.